**The uploaded-file path**

The uploaded-file path is a first-class mode of the report-builder skill in Anthropic's Small Business plugin, not a degraded one, because a large share of owners have tool sprawl and no clean connector. When no connector covers a metric, Claude asks plainly for an export, accepts CSV or XLSX, and maps the header row's columns to the metrics in the report's spec. A missing column is named specifically rather than the metric being dropped silently. The column mapping is recorded in the saved spec for the next run, and the owner receives the same chat summary and workbook.